**Q: Before I block out an afternoon: is the Claude Cookbook's "latency optimization on the Claude API" a list of tips, or something I execute?**

You execute it. "Latency optimization on the Claude API" is a runnable notebook in the Claude Cookbook, and it follows a full workflow. It builds a latency eval (a test that measures response time) for a sample agent. It then applies optimization techniques one at a time instead of all at once. It also checks that output quality stays above a threshold, so speed isn't the only thing being measured. Since it works on a sample agent, you can see the whole sequence of measuring, changing one thing and checking quality before you try the same approach on your own Claude API application.